**Choosing a Wingify tool: campaign or feature flag**

The Wingify plugin for Claude offers separate tools for testing campaigns and for feature flags. The tool names indicate which one matches a given task, and the prefix is the first thing to check: feature flag tools begin with "fe_", and campaign tools do not.

**If the task is to set up a testing campaign:**

- A new A/B campaign points to `create_ab_campaign`.
- A new split URL campaign points to `create_split_url_campaign`.
- Copying a campaign points to `clone_wingify_campaign_tool`.
- Working out a sample size points to `calculate_sample_size_tool`.

The two campaign creation tools are the only names in the plugin's tool list that do not end in "_tool".

**If the task concerns a feature flag:**

- Creating one offers two candidates, `fe_create_feature_flag_tool` and `fe_create_feature_flag_with_defaults_tool`.
- Looking flags up matches `fe_get_feature_flag_tool` or, in the plural, `fe_list_feature_flags_tool`.
- Changing a flag matches `fe_update_feature_flag_tool`.
- Toggling a flag has a tool of its own, `fe_toggle_feature_flag_tool`.
- Removing a flag matches `fe_delete_feature_flag_tool`.

**If the task is about projects, environments or metrics:**

Two more tools carry the "fe_" prefix. A list of projects and environments matches `fe_list_projects_and_environments_tool`. The other, `fe_get_fme_metrics_tool`, is the only tool in the plugin with "metrics" in its name.